**Hi all, my team reaches Claude through the Anthropic-managed option on Google Cloud, and I want a quick terminal command to see our Managed Agents sessions. What should I run?**

Call the beta List Sessions endpoint with this curl command for Google Cloud (Anthropic managed):

```bash
curl https://claude.googleapis.com/v1/projects/$ANTHROPIC_GOOGLE_CLOUD_PROJECT/locations/global/workspaces/$ANTHROPIC_GOOGLE_CLOUD_WORKSPACE_ID/invoke/v1/sessions \
    -H 'anthropic-version: 2026-10-21' \
    -H 'anthropic-beta: managed-agents-2026-04-01' \
    -H "Authorization: Bearer $(gcloud auth application-default print-access-token)"
```

Set two shell variables first: `ANTHROPIC_GOOGLE_CLOUD_PROJECT` for the project and `ANTHROPIC_GOOGLE_CLOUD_WORKSPACE_ID` for the workspace. Both become part of the URL path, which uses the location `global` and ends in `/invoke/v1/sessions`. Three headers follow: the API version, the Managed Agents beta, and a bearer token that `gcloud` prints when the command runs.